**related-skills-surfacer: matching criteria**

The related-skills-surfacer skill in the legal-builder-hub plugin of Anthropic's claude-for-legal repository starts from a task description, meaning what the user was just doing, and looks for community skills in the registry that match it. It applies three criteria:

- There is keyword overlap between the task and the skill descriptions.
- The skill fits the user's practice profile; the example given is not suggesting litigation skills to a transactional lawyer.
- The skill is not already installed.